Before writing any code for a language-tutoring chatbot, a developer wants a quick check from her terminal that Claude answers her. She could assemble a JSON body and headers for `curl`, but the Anthropic CLI, `ant`, builds the Claude API request from typed flags:

```sh
ant messages create --model claude-opus-5-6 --max-tokens 1024 --message '{role: user, content: "Hello"}'
```

Here `messages` is the resource and `create` is the action. `--model` selects `claude-opus-5-6`, `--max-tokens` is set to 1024, and `--message` supplies one user message. The message value is written in relaxed YAML with unquoted keys, and strict JSON is accepted too. `--message` is repeatable, with each use appending one element to the array. She needs credentials that `ant` can resolve, such as `ANTHROPIC_API_KEY` in her environment.